**Version history: "Denying Bash also turns off the PowerShell tool"**

This Claude Code warning concerns Windows with Git Bash installed, where removing the whole Bash tool also disables the PowerShell tool. Before v2.1.287, Claude Code turned PowerShell off in the same way but printed no warning. Before v2.1.305, an interactive session printed the warning on stderr at startup too. From v2.1.305, an interactive session writes it only to the debug log.